`/customize` is a slash command in the Tinydot plugin for Claude that changes the settings and look of a tinydot site. It works with two files. Menus, lists and pages are handled in `settings.json`, while the colors of the site's template are handled in the frontmatter of the root `index.md`.